A university IT administrator, Devon, has forty research assistants in one Claude Enterprise group. He wants each of them to have an identical monthly allowance without entering forty separate amounts. He also worries that one enthusiastic assistant might use up money meant for the others.

A group spend limit fits. In Claude Enterprise, it assigns the same monthly limit to every member of a group, and an Owner or Primary Owner sets it once for that group. The limit is counted person by person. It is not measured against the group's combined total, so a heavy user who reaches it pauses alone while the other thirty-nine keep their full amounts.

The same rule means the figure Devon picks is not a ceiling on the group's total. If one assistant also has an individual spend limit, that individual amount applies to them instead.